**Local `stdio` servers in `managedMcpServers`**

`managedMcpServers` entries in Claude Desktop on 3P can describe local MCP servers that use `stdio`. The app passes such a server no proxy variables. If the server needs a proxy, set `HTTPS_PROXY` in the entry's `env`, or have the entry's `envHelper` script print that variable. When you configure the entry in the admin console, use the **Environment helper script** field.